**Q: What's the overall process for adding Claude as a sign-in option to my connector, and is there one review or two?**

Anthropic reviews two things: your OAuth app and the sign-in option itself. Setting up signing in with Claude (beta) for a connector takes five steps:

1. Create the OAuth app in the Claude Console.
2. Write the sign-in code on your authorization server.
3. Test your connector.
4. Publish the app for review.
5. Submit the sign-in option for review.

In this order, you submit the option after the app is live. There is one alternative: if the Claude Console offers it, you can submit the app and the option together.